**Q: I've written my virtual mic class for the Zoom Meeting SDK on Windows. How do I get the meeting to use it as my microphone?**

Register it before you join. The "Send Raw Data" guide for the Windows Meeting SDK, part of the Zoom plugin (partner-built/zoom-plugin in anthropics/knowledge-work-plugins), uses four steps. Create your audio source, which is an implementation of `IZoomSDKVirtualAudioMicEvent`. Get the audio helper from `GetAudioRawdataHelper()`. Pass the source to `setExternalAudioSource`. Finally, join the meeting. In the code below, `ZoomSDKVirtualAudioMic` is the guide's implementation class.

```cpp
ZoomSDKVirtualAudioMic* virtualMic = new ZoomSDKVirtualAudioMic("my_audio.wav");
IZoomSDKAudioRawDataHelper* audioHelper = GetAudioRawdataHelper();
audioHelper->setExternalAudioSource(virtualMic);
meetingService->Join(joinParam);
```

After the join, your custom audio serves as the meeting's "microphone".